**Troubleshooting: the Request higher limits form is missing or fails**

*Applies to: Claude Models on Google Cloud (Anthropic managed), the Claude API run by Anthropic and accessed through a Google Cloud project.*

**Symptom.** The **Rate limits** page in the Claude Console shows **Contact sales**, or the **Request higher limits** form displays an error when you send it.

**Cause.** The form is closed to organizations in any of three configurations:

* HIPAA readiness is enabled.
* A zero data retention (ZDR) arrangement is in place.
* Customer-managed encryption keys (CMEK) are turned on.

**Fix.** Reach your Anthropic account representative, or contact sales at https://claude.com/contact-sales. Organizations that are eligible for the form may take this route too.

**Related symptom: you need to send a second request today.** Each organization gets one form submission every 24 hours, so a teammate's earlier request uses the allowance. Anthropic Support sends its reply to the address entered in **Contact email**, which makes that inbox the place to check for an answer.

**Related symptom: API usage stopped partway through the month.** The Start, Build, and Scale usage tiers each have a monthly spend cap. An organization that reaches the cap has its API usage paused until the following month. Raising the cap or regaining access earlier also goes through a request for higher limits: state the need for a larger cap in **What are you building, and why do you need higher limits?** If one of the three configurations above blocks the form, take the request to your account representative or sales.